An airline's customer experience analyst is preparing a slide on how much of the company's online traffic its chat assistant actually touches, and she looks for an outside reference point. Netomi President Justin Wexler supplied one. He said Netomi works with the two largest airlines in the world. For one of those two, Netomi handles about 6.4 million chat visits a year, compared with more than 2.2 billion visits across that airline's digital experiences. Wexler offered the gap as an argument against pointing frontier models only at the chatbot, asking, "Why limit frontier intelligence to a corner of the website when it could shape the whole experience?" The figures are Wexler's and cover a single airline.